`POST /rest/agile/1.0/sprint` creates a sprint in Jira Cloud's Agile API. Per the jira-api skill in Anthropic's claude-tag-plugins repository, the body holds `originBoardId`, `name`, `startDate`, `endDate` and `goal`. An existing sprint is changed with `PUT /rest/agile/1.0/sprint/{id}`, whose body can set `state` to `active` or `closed` together with `name`, `startDate`, `endDate` and `goal`.

```
POST /rest/agile/1.0/sprint
{"originBoardId","name","startDate","endDate","goal"}

PUT /rest/agile/1.0/sprint/{id}
{"state":"active"|"closed","name","startDate","endDate","goal"}
```